# Code review: automated Helm retries for self-hosted Claude Managed Agents

A pull request proposes this recovery logic for upgrading self-hosted Claude Managed Agents on Kubernetes:

```text
1. Run helm upgrade with --force-conflicts on every attempt.
2. On timeout, run helm upgrade again immediately.
3. After the last attempt, collect logs.
```

**Comment on step 1.** The flag fits one case: Helm reports a conflict and `.spec.replicas` is the only field involved. That conflict says the replica count was last changed by something other than Helm. Run without the flag, and repeat the same command with `--force-conflicts` only after seeing that single-field conflict.

**Comment on step 2.** A Helm timeout doesn't stop the Job that runs the database migration, and an immediate retry restarts any unfinished index build. Read the logs and look at the Job's status first. If the log is free of problems, a large database might simply need more time, so wait for the Job to finish before the next `helm upgrade`.

**Comment on step 3.** Collecting last is too late, since the migration log can disappear once its Job stops retrying. Capture it while `helm upgrade` is waiting. If it's already gone after a failed upgrade, rerun Helm and read it then.

Suggested diagnostics, all in one terminal:

```bash
server=$(kubectl -n cma-server get deployment -l anthropic.com/role=server -o jsonpath='{.items[*].metadata.name}')
echo "$server"
kubectl -n cma-server logs job/$server-migrate
kubectl -n cma-server logs -l anthropic.com/role=server --prefix --tail=20
kubectl -n cma-server get job $server-migrate
```

Stop when `$server` is empty and check that `kubectl` points to the right cluster. For a search of the entire server log, use `--tail=-1` in place of `--tail=20`.